**What does a single vault look like in the list?**

*I'm new to this and haven't called the Claude API's vault listing yet. What fields would I see for a vault?*

Here is the vault object from the example 200 response of the beta List Vaults endpoint (`GET /v1/vaults`), as it appears inside `data`:

```json
{
  "id": "vlt_011CZkZDLs7fYzm1hXNPeRjv",
  "archived_at": null,
  "created_at": "2026-03-15T10:00:00Z",
  "display_name": "Example vault",
  "metadata": {
    "environment": "production"
  },
  "type": "vault",
  "updated_at": "2026-03-15T10:00:00Z"
}
```

The `id` begins with `vlt_`, and `type` is `"vault"`. It also has a `display_name` and a `metadata` object, here containing one entry. `created_at` and `updated_at` are timestamps, while `archived_at` is null for this vault.